**Reliably detecting that the fallback model answered**

*I count fallback use on Claude Fable 5.2 by looking for `fallback` content blocks. Is that enough?*

It misses sticky turns, which the fallback model serves without any `fallback` block in `content`. For Messages API requests using the beta `fallbacks` parameter, the served-by signal is in `usage.iterations`: look for an entry of `type: "fallback_message"`. Combine it with a check that `stop_reason` is not `"refusal"`, because the fallback model may itself have declined. With the JSON response in `$response`:

```bash
if [ "$(echo "$response" | jq -r '.stop_reason')" != "refusal" ] && \
   echo "$response" | jq -e '[.usage.iterations[]? | select(.type == "fallback_message")] | length > 0' > /dev/null; then
  echo "fallback model served this turn"
fi
```

Both conditions must hold before you count the turn as served by the fallback.